An agent that should stay responsive during a long test run isn't tied to Opus. `claude-haiku-5-5` can do it, and so can `claude-sonnet-5`, `claude-sonnet-5-5` and `claude-sonnet-5-6`. Developers who prefer Opus can pick `claude-opus-5-6`, `claude-opus-5-5`, `claude-opus-5` or `claude-opus-4-8`, the last of which marks where support starts. What these eight models share is support for async tools on the Claude Messages API, in which the application marks a custom tool call as running and delivers the outcome afterwards. Models older than Claude Opus 4.8 reject such requests with a 400 error.